Productivity gains from agentic coding solutions such as Claude Code can stall even after a team adopts them. The cause in many engineering teams is that policies, handoffs, reviews, and approval gates have stayed the same. This stall is the problem taken up by "The AI-native SDLC playbook", the Claude Academy course about using Claude throughout the software development lifecycle (SDLC).